**Q: My understanding is that the Attentive connection tells the assistant to check with me before it schedules a send. Is that right?**

Yes, and scheduling is one of three cases. The Attentive MCP server, which connects an Attentive account to Claude and other AI assistants, instructs the assistant to request your confirmation before creating or changing content, before scheduling sends, and before changing live programs. That is how the plugin's listing in the Claude marketplace describes it: the confirmation step is an instruction that the server gives to the AI assistant. If you ask for a new campaign message and then ask to schedule it, both the content creation and the scheduling are actions for which the assistant is told to ask you first.